**Plain in a file, colored on screen**

Output from the Claude API's `ant` CLI that is redirected to a file or pipe arrives uncolored by default, because color is applied to standard output only on a terminal. Two global flags change that per command, `--color` for on and `--no-color` for off. If `--no-color` seems to have no effect, check the environment for `FORCE_COLOR`, which these flags cannot override. A `NO_COLOR` setting, by contrast, gives way to either of them.

```bash
ant models list --format json --no-color
```